One property-management company has two Claude features: a tenant-email drafter that calls the Messages API, and a maintenance-dispatch agent on Managed Agents. Neither says how many tokens Claude should spend, and the developer assumes that using the same model means getting the same setting.

That assumption is unsafe. The effort parameter, which trades thoroughness against token efficiency, falls back to a default level in both products when it is unset. For some models, though, the Managed Agents default differs from the Messages API default.

Stating the level in both places removes the guesswork, and each product has its own location for it:

- **Messages API:** set `output_config.effort` on the request.
- **Managed Agents:** set `effort` on the agent's model object, or in a session's model override.